**Q: Customer wants a veto over our subprocessors and short-notice on-site audits. Does dpa-review flag these?**

Both get flagged. In the privacy-legal plugin of Anthropic's claude-for-legal repository, the dpa-review skill lists these two clauses among the risks in its processor-side review of a customer's Data Processing Agreement. A subprocessor approval right, meaning a veto, is a problem because the processor could not add infrastructure without getting approval customer by customer. On-site audits on short notice are described as "unworkable at scale." The skill sets no universal counteroffer for either one. It directs Claude to apply the team's own playbook position, on subprocessor changes for the first clause and on audit rights for the second.